Rosa coordinates events and has a developer run an agent that drafts seating plans. The session has several S3 folders attached, and she wants the final plans to land in the one she checks each morning. With Claude Managed Agents on Amazon Bedrock, the developer marks that folder in the beta Create Session request (`POST /anthropic/v1/sessions`) by setting `is_output` to true on its `s3_mount` resource, the entry that mounts an S3 folder into the sandbox. The model is then told to put finished work there. The field is optional and defaults to false, and null also selects false. It needs `mount_as` to be `read_write`, so a `read_only` folder cannot serve as the output.

```json
{
  "type": "s3_mount",
  "mount_as": "read_write",
  "mount_path": "/mnt/final-plans",
  "region": "us-east-1",
  "s3_uri": "s3://event-planning/final-plans/",
  "is_output": true
}
```